**Q: I've spent years hardening web apps against SQL injection. Sanitizing input for an AI agent is basically the same job with the same rules, isn't it?**

It isn't. Anthropic's "Zero Trust for AI agents" guide says that input sanitization does not translate directly from traditional technologies to agents, and it uses SQL injection as the contrast. SQL injection has well-defined patterns and constrained input fields. Agent inputs are freeform and unpredictable, which makes simple enforcement rules insufficient. Some habits do carry over: the guide says you can still define expected schemas, enforce maximum lengths, and reject known bad patterns before they reach the agent. Its higher tiers add pattern matching for known threats, payload filtering, AI-based classifiers and spotlighting, a technique for delimiting untrusted content.